**Q: I'm new to marketing and our drafts are full of technical terms and acronyms. What does the brand-review skill in Anthropic's marketing plugin suggest for keeping that under control?**

A: It calls this industry jargon management and lists four steps. The brand-review skill, from the marketing plugin in Anthropic's knowledge-work-plugins repository, says to define which technical terms the audience understands without explanation. It also calls for a list of jargon that should always be defined or replaced with plain language. Next, specify which acronyms need to be spelled out on first use. Finally, keep an audience-specific glossary for terms that mean different things to different readers.